A disaster-movie plot generator names a specific backup model for the times Claude Fable 5.2 declines a request. A contributor wants to shorten the config by replacing the list of models with a single keyword, leaving the June-dated header as it is.

The Claude API's beta `fallbacks` parameter has two forms, and their header requirements differ. The array form, such as `"fallbacks": [{"model": "claude-opus-4-8"}]`, accepts either `server-side-fallback-2026-06-01` or `server-side-fallback-2026-07-01` in the `anthropic-beta` header. The scalar form, `"fallbacks": "default"`, needs the July value, so the contributor must change both pieces:

```
-H "anthropic-beta: server-side-fallback-2026-07-01"
```

```json
"fallbacks": "default"
```

Only those two dates are valid: any other `server-side-fallback-*` value returns a 400. The July header works with both forms.